# Migration memo: moving an invoice extraction job between platforms

**Background.** Our accounts job reads the text of supplier invoices and needs the number, date, customer, line items and total as fields. It relies on structured outputs, the Claude Platform feature suited to data extraction: unstructured text goes in, and fields that our code can read come out, following the JSON schema we send. The job runs on the Claude API with `claude-opus-4-8`, and we are comparing other places to run it.

**Does the feature's status change with the platform?** It does not for any candidate we listed. Structured outputs are stable on the Claude API, where we are now, and equally stable on Microsoft Foundry, Claude Platform on AWS, Amazon Bedrock and Amazon Bedrock (bedrock-runtime). For Claude Models on Google Cloud, both the Google managed and the Anthropic managed options have stable status.

**Which Opus models can the job name?** Seven Opus IDs support structured outputs. Our current `claude-opus-4-8` is one. The other 4.x choices are `claude-opus-4-7`, `claude-opus-4-6` and `claude-opus-4-5-20251101`. If we combine the move with a model change, the 5.x choices are `claude-opus-5`, `claude-opus-5-5` and `claude-opus-5-6`.

**What is the feature's retention status?** Its eligibility for zero data retention (ZDR) is qualified. Neither the prompts, which contain the invoice text, nor Claude's outputs are stored. The one item kept is the JSON schema, cached for up to 24 hours counted from its last use. Restrictions apply to Covered Models, so any model change should include checking whether the new model is one of them.